# Ticket triage: four candidate keys for CMEK on Claude Platform on AWS

A customer-managed encryption key (CMEK) is an encryption key that the customer controls and attaches to a workspace. This ticket lists four existing keys and asks which can be attached to a Claude Platform on AWS workspace in `us-east-2`.

| Candidate | Verdict | Reason |
| --- | --- | --- |
| Azure Key Vault key | Rejected | Only AWS KMS keys can be registered, which also excludes Google Cloud KMS. |
| Multi-region AWS KMS key | Rejected | The key must be single-region. |
| Single-region KMS key in another AWS account | Rejected | Key and workspace must share an account. |
| Single-region KMS key, same account, `us-east-2` | Eligible | The account and region both match the workspace. |

**Before using the eligible key.** Edit its key policy so that it grants access to the service principal `aws-external-anthropic.amazonaws.com`.

**Registering and attaching.** The Claude Console handles both operations. The external key endpoints are the alternative route, and IAM actions authorize calls to them.

**Closing condition.** Keep this ticket open until the key is attached. Successful registration says nothing about the key policy, and the platform offers no separate validation step. The attach call performs an encrypt/decrypt round with the key, and that round is the implicit validation. A missing grant for the service principal therefore surfaces when the key is attached to the workspace. If the attach fails, reread the key policy first, even though registration went through earlier.